**After an update, some of our Foundry users got a consent prompt in Claude Desktop, and one who declined saw the app close. Is that a bug?**

It's intended. Claude Desktop v2.2553.0 (2026-09-17) made `inferenceFoundryResource` require the user's consent (`consentRequired`) when the value comes from a bootstrap URL, a remote configuration address, that the user configured themselves. `inferenceFoundryBaseUrl` and the other providers' endpoint settings already worked that way. Declining quits the app, and because the resource name is required, each such Foundry install prompts once after updating.

No prompt appears when device management sets the bootstrap URL or when it is covered by `trustBootstrapDelivery: true`. Values delivered by MDM were unchanged. Earlier releases apply a served value without asking.